**Q: Beyond flipping settings, how should we prepare staff for unified Claude? I want people to actually use it.**

Claude Enterprise admins do four things before the pilot and again before the org-wide rollout of unified Claude, which merges chat and Cowork:

- Send the announcement with the start date and where to ask questions.
- Link the employee materials: What's changing for you, the Quick-start and the FAQ.
- Give the helpdesk the IT helpdesk cheat sheet, which pairs likely questions with settings to check.
- Name one person on each team who collects feedback.

For adoption, replace the generic starter prompts in the Quick-start with ones that use your own connectors and files. People adopt faster when the examples look like their work.